An ad platform claims 60 conversions while the CRM shows only 41 leads from that source. The 19-lead gap is an ordinary result of differing definitions and attribution windows, and reporting 60 just because it is larger would mislead. The right response shows both figures, points out the difference and explains the choice, here the CRM's 41 because those are the leads the team worked. This is how Anthropic's growth-pulse skill, in the small-business plugin, directs Claude to handle the mismatch.